A rate-limited search and a successful search come back with the same status code, 200, when a Claude Messages API request uses the web search tool. Telling them apart requires opening the response body and looking at the shape of each search outcome. Successful searches hold a list of result blocks. Failed ones hold a single object whose `error_code` names the problem and whose type is `web_search_tool_result_error`. In both cases the value sits in the `content` field of the `web_search_tool_result` block.